Volunteers at a food bank open a shared report to see donations by neighbourhood. When they pick a month or choose a district from the menu, some charts change and others stay the same. The operations lead wants each selection to reach the charts it was meant for.

Data Studio Skills - Automations.app, a Claude marketplace plugin for building and auditing Google Data Studio (formerly Looker Studio) dashboards, has a skill aimed at this. Named `data-studio-controls-date-filters`, it designs date ranges, dropdown filters and viewer controls, the elements that a person reading a report adjusts. The skill's stated aim is that these controls affect the intended charts and sources. For the food bank, the month picker is a date range and the district menu is a dropdown filter, so both are within the skill's scope. The lead installs the plugin through "Add to Claude" on its listing.